**No `ccr_session_tags_updated` after a tag edit**

A user changes a tag on a cloud session, and the Claude Compliance API Activity Feed shows no `ccr_session_tags_updated` entry. Check whether the session is one that a chat in the unified Claude experience continued in. In that case, the Claude Enterprise organization's feed logs the edit under the chat activity, `claude_chat_tags_updated`.